**How do I stop Claude Desktop from falling back to browser sign-in for Microsoft 365? Mixed fleet: Windows, macOS, some Linux.**

Set the managed configuration key `microsoftAuthBroker` to `required`, a value added in Claude Desktop v1.49585.0 (2026-09-08). Sign-in then fails when the operating system's sign-in broker is unavailable (WAM on Windows, the Company Portal SSO extension on macOS) and never drops to the browser, so the refresh token stays broker-held. The connector also removes the token cache that an earlier browser sign-in left on disk.

Your fleet has two catches. Linux has no broker, so `required` is not supported there. Earlier releases treat `required` as `disabled`, which means browser-only sign-in, so deploy it only once every device runs v1.49585.0 or later.